Three codebases power a true-crime podcast network: Python cleans transcripts, TypeScript runs the editor, and a Ruby app publishes show notes. Each has a hand-written loop that resends declined Claude requests to another model.

All three loops can be replaced with the beta client-side refusal fallback middleware, which retries a request that ends in `stop_reason: "refusal"` on models from a fallback list. Each SDK pairs the middleware with a state object and passes that state in its own way.

In Python, the middleware is `BetaRefusalFallbackMiddleware`, and the state goes in a context block:

```python
state = BetaFallbackState()
with state:
    ...  # make the beta message call here
```

TypeScript uses the function `betaRefusalFallbackMiddleware()`. Its state, `new BetaFallbackState()`, travels in the `fallbackState` request option.

Ruby's class is `Anthropic::BetaRefusalFallbackMiddleware`. The state comes from `Anthropic::BetaFallbackState.new` and is passed as `request_options: {fallback_state: state}`.